**Questions and answers on the skills in Email Design & Copy - Automations.app**

*How many skills does the plugin include?*
Seven are listed for this Claude marketplace plugin: `design-email`, `design-lifecycle-email`, `design-promo-email`, `edit-email-html`, `prepare-poptin-campaign`, `qa-email-html` and `write-email-copy`.

*Which one makes a whole email from a website address?*
That is `design-email`. Given a website URL, with or without a brand kit, it returns a complete branded email made up of a subject, a preheader (the preview text that goes with the subject), copy, responsive HTML to download and a plain text version. New templates, newsletters and announcements are among its intended uses.

*Can it work on an email that already exists?*
Yes. The `edit-email-html` skill revises existing HTML emails. It also turns user-owned designs, copy or mockups into inbox-safe HTML, and it preserves approved copy, brand elements and campaign requirements as it does so.

*Does the review skill send a test message?*
No. According to the listing, `qa-email-html` does its review "without sending anything." It examines the HTML for accessibility, responsive layout, Outlook fallbacks, asset handling, broken or unsafe links, consistent copy, the preheader and the readiness of the marketing footer.

*When is a Poptin package created?*
Only once the user has opted in. At that point `prepare-poptin-campaign` converts approved email HTML and copy into a Poptin Campaign import package. The skill also checks whether a connected Poptin MCP, meaning a Model Context Protocol connection, supports the draft action that was requested.